Monday morning, an on-call engineer at a media company opens a queue of findings that an agent produced over the weekend and asks what to do with them. In the "closing the loop" play of Anthropic's AI-native SDLC playbook, the agent writes each diagnosis as `intent.md` in the Stage 1: Plan format, covering the anomaly and its evidence, a proposed outcome, the affected systems and any open questions.

The service owner or on-call engineer triages the queue with three choices: fix now, schedule or dismiss. Product-facing findings are routed to the product owner. Dismissals are useful too, because they tune the control bands (the statistical thresholds that trigger Claude) and help reduce noise. When a fix ships, the team adds an eval for the incident, following the playbook's continuous evals play, so that such issues are protected against going forward.